Before increasing the traffic that an application sends to the Claude API, it helps to look up the organization's current RPM (requests per minute) and TPM (tokens per minute) maximums. Because the organization's usage tier is assigned automatically and can rise over time, those numbers are worth checking directly. They are viewed in the Claude Console, on the Rate limits page: https://platform.claude.com/spending/rate-limits.